Ask Claude Sonnet 5.5 for a code change and the change itself stays close to the request, but tests, documentation, and small supporting files matching the repository's conventions tend to arrive with it. This occurs at all effort levels and increases as effort rises. Most teams will welcome it. Those who prefer strict scope can add one system prompt paragraph telling the model to stop and report once the requested work is done and checked, to add no unrequested features, tests, files, docs, or refactors, and to mention helpful ones at the end. At `xhigh` and `max` effort, fewer extras and smaller changes result.